**I run Claude Opus 5.5 solo at `medium` over a codebase far too big for one context. Is there a cheaper arrangement with similar results?**

One measured option is to make Claude Opus 5.5 an orchestrator at `high` effort and let Claude Sonnet 5.5 subagents read the parts. On Anthropic's internal defect-search benchmark, run on Claude Managed Agents, that pairing scored mean F1 0.831 for $139 USD per run. It was about level with Claude Opus 5.5 alone at `medium` and cost 31% less. Against Claude Opus 5.5 alone at `high` there was a real gap: 1.9 points lower, for 41% less. The pairing also finished 7.1 points above Claude Sonnet 5.5 working alone.